**Connectors directory as the starting point**

The Connectors directory at https://claude.ai/customize/connectors is where adding an MCP server to Claude as a custom connector begins. A custom connector is a server added by its URL. On Team and Enterprise plans, an Owner adds the custom connector for the whole organization, so a developer on those plans who can't add one should ask an Owner to do it.